A blocked shell command still shows up in a Claude Managed Agents session as an `agent.tool_use` event, with its tool name and input intact. In the event below, the agent tried to delete a directory while `bash` was under the `auto` permission policy, in which the server evaluates each call.

```json
{"type": "agent.tool_use", "id": "sevt_01pqr...", "name": "bash", "input": {"command": "rm -rf /workspace/reports"}, "evaluated_permission": "deny", "evaluation": {"type": "auto", "evaluated_permission": {"type": "deny", "reason_code": "high_risk"}}, "processed_at": "2026-03-25T14:05:12Z"}
```

The server rated the call as high-risk and refused it, and the reason code that reports this is `high_risk`.